**Q: Does `content-modeling` in the Agility CMS plugin for Claude write blog posts? The name sounds like it produces content.**

No, that skill is about structure. `content-modeling` explains, designs or changes the structure of an Agility CMS instance, which includes content models, component models, page models, fields and containers. It is meant for developers and architects, for example when one of them asks how content is structured.

Blog posts are content items, and they belong to a different skill in the same plugin: `edit-content` finds, creates, updates or translates them. A question about which fields a model should have goes to `content-modeling`, while drafting a post goes to `edit-content`.